**First step in trying out skills from your MCP server**

To see whether Claude Code picks up the skills that an MCP server offers through the MCP Skills extension, a developer starts in the terminal by adding the server and then running Claude Code with MCP debugging. For a server named `docs`, with its real URL in place of the placeholder, the server is added like this:

```bash
claude mcp add --transport http docs https://mcp.example.com/mcp
```

The command that follows it is:

```bash
claude --debug=mcp
```